Omar, a regional operations lead, types "look at our sales" into Claude and then spends several messages explaining what he meant. He wants his first message to carry everything.

In the unified Claude experience, where chat and Claude Cowork share one conversation, a request goes in the message box and should include three details:

- **Desired outcome**: what he wants to end up with, like "a one-page summary" or "a spreadsheet with a tab for each region."
- **Format**: how the result is delivered, like a Word document, a slide deck, or a message to paste into Slack.
- **Inputs**: the files, links, or apps Claude should work from.

Omar might write, "Using the attached sales export, write a one-page summary as a Word document." The unified experience is on Pro, Max, and Ultra plans, and on Team and Enterprise plans where **Chat and Cowork unified** is turned on.